**Which methods change a tool runner's state in C#, Go, Java, PHP, and Ruby**

The tool runner is a beta helper in the Claude API SDKs that runs the agentic loop: it sends a request, yields Claude's response to your loop body, runs any tools Claude called, and appends the assistant message and tool results to its history. Your loop body may change the runner's state, and each SDK reacts to that in its own way.

| SDK | Read parameters | Change state | Effect on the automatic append |
|---|---|---|---|
| C# | | `SetParams()`, `PushMessages()` | Skipped for that turn, and the turn's tool calls aren't run |
| Go | `runner.Params` | Modify `runner.Params` | Never skipped |
| Java | `runner.params()` | `runner.setNextParams()` | Skipped, and the yielded message is discarded |
| PHP | `getParams()` | `setMessagesParams()`, `pushMessages()` | Skipped |
| Ruby | `runner.params` | `feed_messages`, reassigning `runner.params[:messages]` | Taken over only inside an `each_message` or `each_streaming` block |

In C#, skipping the append leaves you with work to do: the conversation makes no forward progress unless you push both the assistant message and a tool result. Java sends whatever you passed to `setNextParams()`, unchanged, on the next iteration. PHP continues the conversation from your modified state after either setter is called inside the loop.

Go is the exception among these SDKs. Its runner adds the assistant message and tool results unconditionally, so editing `Params` cannot suppress that step.

Ruby depends on where the call happens. A `feed_messages` call placed between two `next_message` calls adds a message without taking over the history, while the same call inside an `each_message` block does take over.